**How can I tell quickly whether my Zoom Apps SDK integration is basically healthy before I dig into anything deeper?**

Run the three quick probes from the Zoom Apps SDK 5-Minute Preflight Runbook, which comes with the partner-built Zoom plugin in the anthropics/knowledge-work-plugins repository.

The first probe is loading: the app should open inside the Zoom client without a blank panel. The second is SDK initialization, which should succeed and return the capabilities you expect. The third covers authorization: the OAuth flow should complete, and API calls should work with the scopes that were granted. The runbook is meant for use before deep debugging, and these probes cover loading, SDK setup and OAuth in one short pass.